Anyone browsing the Claude plugin marketplace for help with cloud spending on GCP will find a listing devoted to that goal. Cost optimization for GCP infrastructure is what this plugin provides, and its listing opens with the words "GCP cost optimization." The plugin's name is Followrabbit.